**`wait` (Claude API computer toolset)**

`wait` belongs to the computer toolset documented in the Claude API beta Messages reference. It waits for a specified duration. Its input type, `BetaComputerWaitInput`, has a `duration` field, a number measured in seconds, and the maximum allowed value is 300. The example input below requests a two-second wait:

```json
{
  "duration": 2
}
```